**What exactly has to be locked away from other workloads before I put the Agent Proxy key in a Kubernetes Secret?**

To run the self-hosted Agent Proxy for Claude Code (public beta) in a pod, only the cluster's own controllers and administrators may have access. Every other workload or account in any cluster, and every identity one of them can obtain, must be unable to:

- read the Agent Proxy key or the proxy's Secrets
- obtain the cloud identity of the proxy or of its node
- run on the proxy's node
- reach its disk

Check add-ons such as a network plugin, since an add-on can have access to Secrets across all namespaces by default. A second condition, that nothing else can change the proxy, also applies. Use a VM if either can't be confirmed.